**`sandbox_egress_restricted` on Deny Spend Limit Increase Request**

`sandbox_egress_restricted` is an error code that the Claude API's Deny Spend Limit Increase Request endpoint can return, and it comes with HTTP status 403. The code is the value of `error.details.error_code` in the response body. It is not the only possible failure: like any Claude API method, this endpoint can also return the general HTTP errors.